**Notebook code from the Claude Science app**

The **Notebook** in a standalone Claude Science app chat holds code you typed and what it printed, and neither comes over to Claude. The exception is code that is part of the record of how a saved file was made. While you still have app access, you can keep a copy: open the chat's menu, choose **View notebook**, then select **.ipynb**. The result is a zip file whose notebooks don't include plots. Repeat this for each chat.